Parallel operation of two Anthropic organizations is possible during a migration to Claude Platform on AWS, the Anthropic-operated Claude API accessed through an AWS account. The new organization is independent of the existing one, and both can serve traffic at once. A hard cutover is unnecessary, so shift workloads gradually until everything runs on the new organization. Billing stays separate in the meantime: the existing organization keeps its current billing, and the new one is billed through AWS Marketplace.